Anthropic's session-report skill for Claude Code sets a size rule for the analyzer JSON that gets embedded in its HTML usage report. If the JSON is larger than 2MB, Claude is told to trim `top_prompts` to 100 entries and `cache_breaks` to 100 before embedding it. The skill adds that these two sections should already be capped.